`sts:SourceIdentity` is limited per role in Anthropic's Enterprise Frontier Safeguards (EFS) CloudFormation template for a customer-held S3 bucket, so each IAM role accepts only identities naming its purpose. The ingest role takes `anthropic-efs-ingest`, the read role `anthropic-efs-read`, the media-erasure role `anthropic-efs-purge`, and the verify role `anthropic-efs-verify`. The maintenance role accepts four values:

```yaml
sts:SourceIdentity: [anthropic-efs-maint-manifest, anthropic-efs-maint-rewrite, anthropic-efs-maint-reclaim, anthropic-efs-maint-backstop]
```